**Q: I'm about to take our Claude Approvals policy out of observe mode. Is there anything I should settle first? I was going to lower GitHub's required approval count today too.**

Hold that change. Alter the number of approvals that GitHub requires only after the last step of the switch, which is confirming that the **Claude Approvals** check blocks a merge.

Two decisions come before you enforce the policy in `.claude/approvals.yml`:

- **Files**: pick the ones that need a person's approval whatever Claude finds, and cover them with a rule whose `paths` list is narrowed to those files.
- **Branches**: list each branch whose merges the check should gate, because an enforced policy also covers pull requests into branches other than the default branch.